A hospitality group with several subsidiaries uses a staff-rota planner built on the Claude API. Its IT manager has confirmed that Anthropic said yes, yet the planner's lookup of the group's record doesn't reflect it.

The planner's team has already done the first troubleshooting check for zero data retention (ZDR), which is asking about the state of the end customer's application. The second check concerns the link. The record is a user profile, and the team should ask the group whether it linked that profile to the same organization that Anthropic approved.

For as long as `programs.efs.features.data_retention_exemption.status` isn't `active`, the group's requests go through the workspace with 30-day retention. The API response states no cause, which is why this is a question for the customer. If the link turns out to be right, the team next reviews its own prerequisites, terms and access type.